Switching a Java client from one cloud platform to another keeps the same pattern in the Anthropic Java SDK: create the platform's backend object and hand it to the client builder.

```java
AnthropicClient client = AnthropicOkHttpClient.builder()
    .backend(BedrockMantleBackend.fromEnv())
    .build();
```

`BedrockBackend`, `VertexBackend`, `FoundryBackend`, the beta `AwsBackend` or the beta `GoogleCloudBackend` fits in the same position, given its own artifact in the build. All six classes can be created through `builder()` as well as `fromEnv()`, and the receiving method is always `.backend()`.